**My Claude agent has to finish within a fixed number of seconds. Can I get there with a task budget?**

Only indirectly, so it isn't the best tool. A task budget on the Claude API is an allowance of tokens shared by every request in an agent loop, and tokens aren't seconds. When your limit is in seconds, a clock shown to the model is a better fit. The model has no clock of its own, so you add the elapsed time against your limit to the end of the newest user message before each request, and it paces its work to that. Because a clock is a signal and won't help if a call stalls, define a timeout in your code as well.